**Claude Enterprise in-app surveys: what can an admin configure?**

Admins control four things: the questions, the audience, the timing and the placement. A survey comes with default questions about the value that people get from Claude, and an admin can change any of those questions or remove them. The admin also chooses who gets a survey, when it runs, and where it appears.

For context on placement, members see a survey as a short card at a natural break in their work. That means after a reply in chat, between tasks in Cowork, or after Claude finishes responding in Claude Code.